# Decision guide: which settings apply when nobody can answer Claude Code's approval dialog?

Claude Code's server-managed settings (Claude for Teams and Enterprise) can include items that need consent through a security approval dialog. Find your situation below.

**An interactive session can't show the dialog, or an error closes it before you answer.** The delivered settings aren't applied and the last-approved ones remain. The next session able to show the dialog does so.

**`claude install` or `claude update`.** Both run on the last-approved settings and leave the dialog for your next interactive session; versions before v2.1.246 tried to show it mid-command. The exception is when startup waits for the settings fetch, such as with `forceRemoteSettingsRefresh` set or on a Claude apps gateway deployment. The dialog then appears during the command, and a piped install fails (`Raw mode is not supported`).

**A `claude plugin` command with terminal output but no keyboard.** This means input piped or redirected on Windows, or on macOS and Linux with `/dev/tty` also unavailable. When startup doesn't wait for the fetch, delivered settings aren't applied. With cached settings, the command uses the last-approved ones. Without them, a command that changes plugins or marketplaces stops with an error. Run `claude` in a terminal to see the dialog. Piping or redirecting output as well makes the run non-interactive.

**A non-interactive run**, such as `claude -p`, an Agent SDK session, the VS Code extension's chat panel, or the desktop app's Code tab. No dialog is possible. The settings usually apply for that run if a gateway sent them, or if the machine's `forceLoginOrgUUID` is unset or includes the sending organization (on v2.1.337 or later, with it unset, the same test applies to `allowedAdminConsoleOrgUUIDs`). They aren't recorded as approved and usually aren't cached, so the next run fetches again.